A news-summarization product runs on Claude Models on Google Cloud (Anthropic managed). Its operations engineer wants a dashboard showing spend and throughput ceilings, plus traces flowing into the team's monitoring tool.

The Admin API covers all three on this platform. Using the organization-level base URL and the platform's credentials, she can call:

- **Workspaces:** create, get, list, update, and archive on `/v1/organizations/workspaces`.
- **External keys** for customer-managed encryption keys (CMEK): create, get, list, update, and delete on `/v1/organizations/external_keys`.
- **Usage and Cost Analytics API** (beta): `/v1/organizations/analytics/usage` and `/v1/organizations/analytics/cost`.
- **Legacy Usage and Cost API**, usage endpoint: `/v1/organizations/usage_report/messages`.
- **Rate Limits API** reads: `GET /v1/organizations/rate_limits` and `GET /v1/organizations/workspaces/{workspace_id}/rate_limits`.
- **Telemetry destinations API**, to send OpenTelemetry traces to an observability platform.

Her dashboard takes spend from the beta cost endpoint and ceilings from the two rate limit reads. The telemetry destinations API handles the traces.